**How to manage MCP servers and connectors after Claude Desktop v6.28899.2**

These steps are for administrators of third-party (3P) deployments and reflect changes released on 2026-11-19. MCP servers supply tools that Claude can call.

**Decide on lasting approvals.** The release added an "Allow for all tasks" choice for tools of a plugin's remote MCP server, in Chat and in Cowork's Manually approve mode. The approval also covers unattended scheduled Cowork tasks, unless `mcpScheduledTaskApprovalLifetimeDays` is set. To remove the choice, set `mcpPersistentAlwaysAllowEnabled` to `false`.

**Account for that key's second effect.** With `mcpPersistentAlwaysAllowEnabled` at `false`, Claude also asked again before reading or acting on a saved private-network site in the built-in browser.

**Check server names for clashes.** When a person's MCP server from `claude_desktop_config.json` or an extension had the same name as the organization's server, or a similar one, Chat, Cowork and Code used the organization's. The person's server stayed off and the app said why. Someone who needs both can rename their own server where it is defined, which brings it back.

**Make refusals useful.** A person who clicks Connect on a managed connector's page may be refused by the organization's server with HTTP 403. From this release, the error could show the message of a JSON-RPC error in the response body. Have the server return a JSON-RPC error whose message says whom to ask for access. A body of any other kind produced the usual error.